When every entry in a list should have a defined shape, the JSON schema needs an `items` definition. The Claude PHP SDK writes one into a structured outputs schema only if the entries are instances of a class implementing `StructuredOutputModel` and that class is declared on the property. You can declare it in a docblock of the form `/** @var MyModel[] */`, or pass it as `itemClass` to the `#[Constrained]` attribute, as this model does.

```php
use Anthropic\Lib\Attributes\Constrained;
use Anthropic\Lib\Concerns\StructuredOutputModelTrait;
use Anthropic\Lib\Contracts\StructuredOutputModel;

class Player implements StructuredOutputModel
{
    use StructuredOutputModelTrait;
    public string $position;
}

class Team implements StructuredOutputModel
{
    use StructuredOutputModelTrait;

    #[Constrained(itemClass: Player::class)]
    public array $players;
}
```